"What are the milestones?" asks the director of a wind energy developer. Her engineer has proposed training Claude on the company's land easement agreements, and she wants the project laid out in phases before approving it.

Fine-tuning Claude for legal summarization, which means training it on a custom dataset, has four steps:

1. **Identify errors.** Collect easement summaries that were inadequate.
2. **Curate a dataset.** Compile those cases, with each original agreement alongside a corrected summary.
3. **Perform fine-tuning.** Retrain the model on the dataset to adjust its weights and parameters.
4. **Improve iteratively.** Add new examples where Claude underperforms as it keeps generating summaries.

The fourth phase has no single finish date, because fine-tuning is not a one-time process. The engineer's plan also needs to name Amazon Bedrock, currently the only place where fine-tuning Claude is available.